A florist's nephew set up her shop's website and mentioned that the new web address might not work until "the DNS" was sorted out. She has a community plugin installed that explains things from zero, but she doesn't know what to type to make it run.

The plugin is eli5, from the GitHub repository anthropics/claude-plugins-community. It is invoked with a slash command, meaning a command that begins with `/`. She types `/eli5`, then the topic she wants explained:

```
/eli5 how does DNS work
```

Any other topic can take the place of the words after `/eli5`. The result is an HTML artifact with big pictures and very few words, intended for a complete beginner.

That repository is deprecated and will be archived, then deleted. Plugins installed from its marketplace may stop loading, and the README asks users to install them again from claude.ai/plugins.